Scheduled tasks in Claude Desktop changed their caching request in v19.28495.1 (2026-12-15), on third-party (3P) installs without the Admin Console. They began asking the organization's model provider to cache the conversation for five minutes, where they had asked for an hour before. The five-minute cache costs less to write. The trade-off is that a run that pauses for longer than that can cost more.